Some RBAC Groups in a Claude Enterprise organization can't be renamed with the Claude API's beta Update RBAC Group endpoint, even though renaming is what that endpoint does. These are the groups that came from an identity provider, and the API is barred from modifying them. They can be recognized by their source type, which has the value `"scim"`.